A developer troubleshooting a Claude Code hook may need to check its registration, read its execution logs, inspect the JSON that went in and came out, or see timing information. All four kinds of detail are available in debug mode. According to the hook-development skill in the plugin-dev plugin, the command that enables this mode is `claude --debug`.